An Agent tool call that omits `subagent_type` normally runs Claude Code's `general-purpose` subagent, but it fails with `subagent_type is required` once the built-in subagents have been switched off. SDK users who want to start from a blank slate switch them off deliberately, dropping types such as Explore and Plan along with `general-purpose`. The switch works only in non-interactive `-p` runs and is the environment variable `CLAUDE_AGENT_SDK_DISABLE_BUILTIN_AGENTS`:

```bash
export CLAUDE_AGENT_SDK_DISABLE_BUILTIN_AGENTS="1"
```